Daniel is a platform engineer responsible for a dozen repositories. His company has written guidance for code reviewers, and he needs one home for it, plus a way to say which guidance applies to which repository.

That work belongs to `qodo-manage-standards`, one of two skills in the Qodo Standards plugin in the Claude marketplace. The skill discovers, configures and manages Qodo Review Standards, and it does so using managed tools through either of two routes: MCP or the CLI (command-line interface). Both of Daniel's needs appear among its listed uses. Setting up a skills/plugin repository for reviews gives him the single home. Mapping review skills to target repositories lets him assign the right review skills to each codebase. He would use the skill for the repository setup and then for the mapping.